"User-defined," "Anthropic-schema" and "server-executed" are labels that tell a Claude API developer how the work on a tool is divided. A user-defined tool leaves both the schema and the execution to the developer. An Anthropic-schema tool arrives with a schema that Anthropic publishes, while the application still runs the code. A server-executed tool is run by Anthropic once the request enables it. Every tool belongs to one of these three groups, and the place where its code runs is what sets the application's duties.